# Reading a Go tracing bootstrap for the Anthropic SDK, one statement at a time

The following startup code makes a Go program print the OpenTelemetry spans from its Anthropic SDK calls to the console. A span is the record of one operation, and a trace is a tree of related spans.

```go
exporter, err := stdouttrace.New(stdouttrace.WithPrettyPrint())
if err != nil {
    panic(err)
}
provider := sdktrace.NewTracerProvider(sdktrace.WithSyncer(exporter))
defer provider.Shutdown(ctx)
otel.SetTracerProvider(provider)
otel.SetTextMapPropagator(propagation.TraceContext{})

client := anthropic.NewClient()
```

**The exporter.** An exporter decides where spans go, and this one writes them to the console. `stdouttrace.New(stdouttrace.WithPrettyPrint())` has two return values, the exporter and an error, so the next lines check `err`. The package lives at `go.opentelemetry.io/otel/exporters/stdout/stdouttrace`.

**The tracer provider.** `sdktrace.NewTracerProvider` receives the exporter wrapped in `sdktrace.WithSyncer`. A deferred `provider.Shutdown(ctx)` comes directly after it. The name `sdktrace` is an alias, declared in the import block as `sdktrace "go.opentelemetry.io/otel/sdk/trace"`.

**First registration.** `otel.SetTracerProvider(provider)` registers the provider. Position matters for this line, because the provider must be registered before the first SDK call that should be traced.

**Second registration.** `otel.SetTextMapPropagator(propagation.TraceContext{})` registers a propagator, the component that carries trace context in request headers. OpenTelemetry for Go starts with no propagator at all. Deleting this line would stop the SDK from sending the `traceparent` header, and Claude API spans could then not join the program's trace. When API spans fail to join, an absent propagator is one cause to check.

**The client.** With both registrations done through the `otel` package, `anthropic.NewClient()` needs no tracing options.